**Q: We pointed our self-hosted Claude Managed Agents server at Microsoft Foundry. That takes Anthropic out of the picture entirely, right?**

Not entirely. What changes is the network destination. When Microsoft Foundry is the inference provider (the service answering the server's model calls), your server's connection goes to Microsoft Foundry, and it has no direct connection to Anthropic. The model behind those calls, however, is still operated by Anthropic, and Anthropic still processes them. Since every model call carries the conversation so far, including prompts, tool inputs, and tool results, describe the setup as "connects to Microsoft Foundry, processed by Anthropic."